A team that already manages its tools and permissions in Google Cloud can remain within them while building on the Claude Platform. According to Anthropic, this is possible because the Google Cloud IAM credentials the team already holds work with the offering that became generally available on October 22, 2026, called Claude Models on Google Cloud (Anthropic managed).